Amazon Bedrock appears twice among the platforms for Claude Mythos 5.1, each time with its own prefixed model ID.

| Platform | Model ID |
| :---- | :---- |
| Amazon Bedrock | `anthropic.claude-mythos-5-1` |
| Amazon Bedrock (bedrock-runtime) | `global.anthropic.claude-mythos-5-1` |

Both differ from `claude-mythos-5-1`, the plain ID used on the Claude API. Use of the model requires verification through one of Anthropic's verification programs.